**Steps 7 to 10 of Claude for Manufacturing setup, in order**

The `onboarding` skill of the Claude for Manufacturing plugin runs twelve steps to configure the plugin for a plant. Steps 7 to 10 come after vocabulary and sites and before the profile is shown for approval.

**Step 7: capability and machining data.** Claude records the materials the plant works, its processes, its size envelope, the tolerances it has shown it can hold and the certifications it has. Aspirational capability is excluded, since this record is what decisions to decline work rest on. Machining data for quoting follows in the same step.

**Step 8: standards, clauses and suppliers.** Four things are captured: the standards to which the plant is certified, its standard supplier quality clauses, its standard commercial terms and its approved supplier list by commodity. The last feeds `supplier-quote-request`, which builds its candidate list from it. Existing lists are requested as documents instead of being rebuilt in conversation. If the ERP (NetSuite or Infor M3) is live, Claude reads the vendor list there and asks only which vendors are approved for what.

**Step 9: templates.** For each of the five controlled documents, the plant supplies one real example, and the structure comes from that example. A generic version is never the basis: the skill holds that an 8D report required by a customer has a contractual shape, so admitting a gap is better than supplying a believable substitute.

**Step 10: commercial rates.** Claude takes the labor rate, burden rate, margin rules and downtime cost per hour. A pointer to whoever holds the numbers is not enough; the actual values are captured so that `quote-build` and `daily-production-report` can price without asking again. The plugin's `shared/secret-config.md` holds the full rule.